Noor runs operations at a design agency, where the team's Claude projects are labelled under a few categories. She tracks those categories in a spreadsheet that keeps going stale, and she wants a script that reads them from the organization instead.

The beta organization API in the Anthropic Python SDK calls these categories project tag keys. Calling `client.beta.organization.apps.project_tag_keys.list(**params)` sends GET /v1/organizations/apps/project_tag_keys and returns a `SyncPageCursor[BetaProjectTagKey]`. When Noor already knows a key's ID, `retrieve(project_tag_key_id)` sends GET /v1/organizations/apps/project_tag_keys/{project_tag_key_id} and gives back a single `BetaProjectTagKey`.

```python
def read_keys(client, project_tag_key_id, **params):
    keys = client.beta.organization.apps.project_tag_keys
    return keys.list(**params), keys.retrieve(project_tag_key_id)
```

Her script can only read the keys. `retrieve` and `list` are the only methods listed for the keys themselves, so there is no create, update or delete call at that level.